Extra fields in a Claude API response survive intact when you use the Anthropic TypeScript SDK (`@anthropic-ai/sdk`): they are not stripped, and they are not validated either. The remaining obstacle is the TypeScript compiler, which rejects access to a property that the response type lacks. You can get past it in either of two ways, a cast of the response object to the type you need or a `// @ts-expect-error` comment.

```typescript
// message is a response object; some_prop is a placeholder name
// @ts-expect-error not in the SDK's types
const value = message.some_prop;
```